**The preserved-thinking check and what it compares**

The preserved-thinking check is a Claude API verification that a replayed `thinking` block still matches the conversation that produced it. It applies only to models with preserved thinking, for example Claude Fable 5.2, Claude Mythos 5.1 and Claude Haiku 5.5. Three parts of a request are compared: the `system` prompt, the `tools` array and the `messages` array. An audit for migration therefore has to cover every code path that touches any of those parts between two requests of the same conversation.